An engineer at a holding company is joining claude.ai chat records to an internal table of subsidiaries. Each record seems to name its organization twice, in two different formats, and she has to choose one as the join key.

Both values come from the Compliance API's List chats endpoint, `GET /v1/compliance/apps/chats`, and look like this on a chat object:

```json
"organization_id": "org_abc123",
"organization_uuid": "abcdef01-2345-6789-abcd-ef0123456789"
```

The `organization_id` field is deprecated. The `organization_uuid` field gives the UUID of the organization that the chat belongs to and is not marked deprecated, so it is the one to build the join on. The choice also works for filtering, because the endpoint's `organization_ids[]` query parameter accepts either an `org_...` ID or an organization UUID.